**Recipe: tag an API buyer's requests, with variations for cloud platforms**

*Goal.* Attribute Claude requests to a company that buys API access from you, by means of a user profile (a registered end customer with a `uprof_` ID).

*Base recipe, Python SDK on the Claude API.*

```python
profile = client.user_profiles.create(
    name="Example Corp",
    access_type="passthrough",
    external_user_details={"reference_id": "cust-123"},
)
message = client.messages.create(
    model="claude-opus-5-6",
    max_tokens=16000,
    messages=[{"role": "user", "content": "Hello"}],
    user_profile_id=profile.id,
)
```

Three values describe the buyer: its company name, `passthrough` as the access type because it purchases API access, and a `reference_id` placed inside the `external_user_details` dictionary. Creation isn't idempotent, so store `profile.id` and reuse it on every later request for this customer.

*Variation for Amazon Bedrock, Vertex AI or Microsoft Foundry.* These platforms lack the profile endpoints, and the work happens in a set sequence. First create the profiles in a Claude API organization. Next link your cloud account to that organization. Send the ID only after the link is in place.

*Substitution.* For Bedrock and Vertex AI traffic, an organization on Claude Platform on AWS can replace the Claude API organization in the first step. That option isn't listed for Foundry, whose profiles are created in a Claude API organization.

*Limits.* Foundry attribution applies only to deployments hosted on Anthropic. On Bedrock, only certain models and endpoints take the ID, and sending it elsewhere can return a 400. On Bedrock and Vertex AI, a response that succeeds is not proof that the ID matches a profile.